A veteran histology researcher has spent two decades at the bench and has never typed a question into an AI tool. His younger colleagues in bioinformatics keep recommending a course, and he assumes it is written for people who code. The course they mean is AI Fluency for Scientists, a beta program on Claude Academy, and it covers him as much as them. Its audience is working scientists in the life sciences, whether their work is at the bench, computational or clinical. No AI experience is needed to start. He, the bioinformaticians down the hall and a clinical researcher in the same department can all take the same course, and he does not need to study anything about AI first.